Before a file-writing call from a streamed Claude API turn touches the disk, hand-written Python code should answer three questions. Did the turn stop in order to call tools, meaning `stop_reason` is `"tool_use"`? Do the parsed arguments in `block.input` have the expected types? Does the path, once resolved, stay under the project root? A "no" to any of them means the tool is not executed. Correct types say nothing about where a path leads, which is why the last question is separate. The client has to check the arguments itself once the tool sets `eager_input_streaming`, the flag under which the server stops validating input.